**A coaching app asks Claude to show its work twice**

Runners using a marathon training app get weekly plans from Claude. To check how a plan was reached, the developer added a follow-up prompt, "Explain how you arrived at this," and stored the reply. It doubles the number of calls, and nothing appears on her debug screen until the second one finishes.

With adaptive thinking on the Claude API, the reasoning is available in its own form. Claude's reasoning can be read through thinking blocks, and it can also be streamed, so her debug screen can receive it as it arrives. She can read the blocks when reviewing a finished plan and stream them when watching a plan being produced. Anthropic's cookbook guide "Work with thinking blocks" shows how to use adaptive thinking, how to read and stream the reasoning, and how to count the tokens that it takes.